**Our company pays for Claude, but I got a 403 Forbidden after logging in to Claude Code. Does that mean it's a separate purchase?**

No. Claude Code is included with paid Claude plans and with Console (API) access. Sign in with your work account, and single sign-on (SSO) is handled automatically.

A 403 Forbidden after login usually means your admin hasn't enabled Claude Code for your workspace yet, so asking them to turn it on is the first thing to do. The other possible cause is a corporate proxy interfering. If the admin confirms that Claude Code is already enabled for the workspace, look at the proxy next.